No bucket has been added yet when an organization without Legacy Zero Data Retention creates its workspace on Claude Platform on AWS, and that affects one choice at https://platform.claude.com/settings/workspaces. The workspace should be new regardless of how many already exist, and it should get no traffic before the beta feature is enabled on it. The option to leave unselected during creation, because it depends on the bucket, is the **Enterprise Frontier Safeguards** card.